A bookkeeper works through invoices with an assistant built on Claude, then steps away for a twenty-minute phone call. The developer who built the assistant asks what his code must do when she returns, since it normally sends only her newest message.

The assistant uses message threads, a Messages API feature in public beta since November 2, 2026, in which Anthropic holds the conversation in memory between turns as a thread. A thread expires 5 minutes after its last request. A twenty-minute break is well past that limit, so the thread is gone when the bookkeeper sits down again. The client then resends the full conversation, and that request starts a new thread. From there, requests go back to carrying only the new messages and the ID of the previous response. The developer's client needs to keep the full conversation so that it can resend it.